**Three uses of `served_version_id`**

`served_version_id`, the body parameter of Update Plugin (`POST /v1/organizations/plugins/{plugin_id}`) in the Claude Enterprise Plugins API, has a different effect depending on the version passed. An earlier version rolls the Plugin back. A later version, one that was stored without being served, starts being served to members. The version already served is pinned with no change to what members get. None of the three creates a new Plugin version, and the resulting pin cannot currently be undone.